It is ten minutes before the end of Kenji's shift at a video streaming service's support desk. In an escalation's thread, Claude Tag has pointed to an earlier ticket as a likely duplicate and left a drafted reply for the customer. Kenji is tempted to merge the two tickets and paste the reply unread.

The right routine has two checks first. Before merging tickets or sending a reply, an agent should open the ticket Claude matched and read the draft.

That review is the agent's role when Claude Tag triages an escalations channel. Claude matches escalations to earlier tickets and writes a first response, but it does not send the reply, and the draft waits in the thread. Kenji opens the matched ticket, confirms that it describes the same playback fault, reads the draft through, and then sends it from the support tool.